# Handover letter: our Claude Managed Agents estate

Dear Priya,

You're inheriting agents in two homes, so here is what differs between them.

Most of them live on Claude Platform. Since December 3, 2026, when Anthropic released its Terraform provider in beta, we have described them as code. The provider installs from the Terraform Registry:

```hcl
terraform {
  required_providers {
    anthropic = {
      source = "anthropics/anthropic"
    }
  }
}
```

At launch it handled organization resources, such as workspaces, service accounts, Workload Identity Federation issuers, and federation rules. It also handled Claude Managed Agents resources, such as agents, environments, vaults, and skills.

The logistics agents run on Amazon Bedrock, where Claude Managed Agents launched in beta on December 1, 2026. AWS operates that service and the usage appears on the AWS bill. When a teammate lacks access, start with AWS IAM, which governs it. The provider's launch coverage on Bedrock was agents, memory stores, and memories, so check before copying a Claude Platform module across. Should we ever adopt Claude Platform on AWS or Claude Models on Google Cloud (Anthropic managed), the provider managed many of its resources on those.

One chore remains. Fast mode was removed for Claude Opus 4.8 on November 30, 2026, and an old research agent still sets `speed: "fast"` on that model. We want it to stay on Claude Opus 4.8. Update it with a `model` object that omits `speed` and restates each setting worth keeping. A new agent version results, and you put it to use with the same changes that a model retirement calls for.

Good luck,
Tomasz